**Reading a connected Claude trace from the inside out (Java)**

Start at the deepest span of a trace that joins Claude API spans to a Java application's own OpenTelemetry traces. That innermost span is the API span. One level up is the span from the Anthropic Java SDK, and above that is the span the application opened, for example one named `summarize_issues`. To obtain this containment, the application makes its SDK call from within its own span.